# Troubleshooting: Claude's search misses a conversation in Claude Desktop on 3P

**Symptom.** In Claude Desktop on third-party (3P), version 19.56994.0 or later, you ask Claude about an earlier chat or task, and Claude doesn't find it or can't search at all.

**What normally works.** Claude can search from a chat or a task. The search finds tasks, chats, and archived sessions, so archiving is not the cause. Claude can also list recent chats and tasks with it and read one.

**Causes tied to the conversation you are looking for**

- *It is on the other side of a project boundary.* Inside a project, Claude finds only that project's chats and tasks. Outside a project, it finds only those that belong to no project. Ask from the matching place.
- *It is a scheduled run, a project chat, or a thread of a project chat.* The search doesn't find these sessions.
- *A safety check stopped it.* In Claude Desktop 20.3155.0 or later, the search omits a chat or task in which a safety check blocked Claude's reply, unless another attempt got past the block.

**Causes tied to where you are asking**

- *You are in a scheduled run, a project chat, or one of its threads.* Claude can't search from these sessions.
- *You are in a task or chat without memory.* Claude can't search from it. In Claude Desktop 20.10192.0 or later, Claude can't use the list of tasks, its other way of reaching sessions, from such a task either. The limit runs one way: other chats and tasks can still find a session without memory.